**What "thread" means in a Claude Managed Agents multiagent session (beta)**

"Thread" names the unit in which one agent runs when a coordinator agent delegates to others within a session. It is an event stream with isolated context and a conversation history of its own. Five things in a thread are taken from the config of the agent that runs there: the model, the system prompt, the tools, the MCP servers and the skills. The isolation does not extend to storage, because all agents in the session share a container and filesystem.